A no-PHI record, which marks an organization as not processing protected health information (PHI), must stay off the current organization of a company that holds both a Business Associate Agreement (BAA) and Legacy Zero Data Retention (ZDR). That organization might already hold PHI. While adopting Enterprise Frontier Safeguards (EFS, in beta) on Claude Platform, such a company avoids three actions:

* answering **No** to the organization's PHI question
* linking the organization from another organization
* requesting the record